Mastering a track takes a long time on an indie musicians' platform, and its Claude-powered assistant sits frozen until the audio job ends. As a workaround, the developer replies "started" and later pastes the outcome in as ordinary chat text.

The Claude API supports async tool calls for slow custom tools. A `tool_result` block, the answer to Claude's `tool_use` block, can carry an optional `status` field. With it, the app answers the mastering call before the job finishes and delivers the real result in a later `tool_result` block.

Placement still matters. The first `tool_result` for the call must directly follow the assistant message that made it, while later blocks for that call go in later messages. Setting `status` is only one part of the change, because async calls place further requirements on the request and on the app's tool loop.